**Surely getting SMS sessions for a whole Zoom Phone account needs a different scope than getting one user's sessions?**

The scope name is the same for both. In the granular OAuth scopes reference of the Zoom plugin for Claude (anthropics/knowledge-work-plugins), "Get user's SMS sessions" and "Get account's SMS sessions" each map to `phone:read:list_sms_sessions`. Both endpoints show it three ways: unsuffixed, as `phone:read:list_sms_sessions:admin`, and as `phone:read:list_sms_sessions:master`. So even the account-level endpoint is listed with the bare form. This scope is distinct from `phone:read:sms_session`, which the reference assigns to "List user's SMS sessions in descending order", "Sync SMS by session ID" and "Get SMS session details".